**Q: My connection dropped near the end of a long streamed reply from a Claude 4.5 model. Do I really have to regenerate the whole thing?**

Often you don't. With Claude 4.5 models and earlier, a streaming Messages API request cut off by network issues, a timeout or another error can be resumed from the point of interruption, which spares you from re-processing the entire response. Keep what you received, send a new request with that partial output as the start of an assistant message, and stream the remainder.

There are limits. Tool use and thinking blocks can't be partially recovered, so resume from the most recent text block. If the stream used structured outputs or strict tools, discard the partial output and resend the request. Claude 4.6 and later models put the partial response in a user message instead.